Each product squad at a weather app company needs Claude to reach the same repositories and plugins from its Slack channel. Today an admin repeats the configuration whenever a squad forms, and the developer wants a script to do it.

A Claude Tag Bundle fits. Claude Tag is Claude working as a teammate in Slack, and a Bundle is a named set of access to the organization's tools. The Claude Tag API, a beta open only to Claude Enterprise organizations, attaches a Bundle to a channel or a workspace. It also changes the Bundle's instructions, GitHub repositories, loaded plugins, service credentials, and allowed or blocked domains.

The script shouldn't assume that every edit succeeds. Bundles have rules and limits that determine whether the API accepts or refuses a change, so it needs to handle a refusal. Making changes requires the `write:claude_tag` scope.